**Rollout plan: preparing user profiles for a customer list**

Suppose a software company has forty customers to move onto Linked billing, the Claude Platform OAuth beta feature that bills Claude API requests to a customer's Claude organization. Each link needs a user profile, a record in the company's own organization that stands for a customer. The plan sorts the customers before any code runs.

**Count organizations.** One profile is needed for each Claude organization that will link. A customer whose teams share one organization gets one profile, and a customer with three separate organizations gets three.

**Reuse what exists.** A customer that already has a profile skips creation, unless that profile is archived.

**Create the rest, once each.** With the Anthropic Python SDK, the call sends a name and the company's own customer ID as `reference_id`:

```python
client = anthropic.Anthropic()

profile = client.user_profiles.create(
    name="Example Customer Inc.",
    external_user_details={"reference_id": "cust_2abc3def"},
)

print(profile.id)
```

The printed value looks like `uprof_01HV9Z`. It goes on the customer's record right away, because the pushed authorization request that starts the approval sends it as `user_profile_id`.

**Make the script safe to rerun.** `reference_id` is not a uniqueness key. Running the call twice with `cust_2abc3def` produces two profiles. The script therefore looks for a saved profile ID on the record and skips any customer that has one.

**Check the access type.** If Anthropic has limited the company's organization to billing customers, each create request must also send `"access_type": "passthrough"`, which the code above omits. A profile without it can't be billed. The reused profiles need attention too: for those, the company updates `access_type` on the existing profile and does not create a replacement.